**Calling Claude 4.6 and earlier models on Bedrock with `ant`**

Reaching Claude Opus 4.6, Claude Sonnet 4.6 or any other Claude model numbered 4.6 or lower on Amazon Bedrock through the `ant` CLI takes one extra step. The CLI's default API version is `2026-10-21`, and those models lack support for it on Bedrock, where requests that send it can return a 400 error. The fix is a request body supplied on stdin that includes the value `bedrock-2023-05-31` for the `anthropic_version` field:

```json
"anthropic_version": "bedrock-2023-05-31"
```